To run one of Anthropic's samples that unlink a customer through `auth.claude.com` in the Claude Platform OAuth beta, first have a JWT for your app's **Expected audience**. Either save it to a file and set `CLIENT_ASSERTION_FILE` to name that file, or paste it over the placeholder `YOUR_CLIENT_ASSERTION_JWT`. The Python sample, where `assertion_file` is the path taken from that environment variable, puts the file's contents in the JSON request body:

```python
"client_assertion": assertion_file.read_text().strip(),
```

This JWT, used as the app's client authentication, is called the client assertion.